# How the judge grades answers in the Claude Cookbook RAG guide

Retrieval augmented generation (RAG) lets Claude answer from a knowledge base by retrieving relevant passages first. The Claude Cookbook guide "Retrieval augmented generation" (published July 2, 2024) measures retrieval and end-to-end quality separately. The end-to-end test uses one model as the judge of another: in the recorded run, Claude 3 Haiku wrote the answers and Claude 3.5 Sonnet graded them.

For each question the judge receives a Generated Answer from the pipeline and a reference Correct Answer, compares the two, and replies in XML:

```xml
<content>
<explanation>...</explanation>
<is_correct>true</is_correct>
</content>
```

A wrong answer gets `false` in the `is_correct` element.

Claude 3.5 Sonnet graded on substance in that run. An answer passed when it carried the same core information as the reference. Extra detail, added code examples and a missing minor point did not cost the pass, provided that nothing contradicted the reference.

Two kinds of defect produced a fail. The first was leaving out a critical piece of the reference. The second was contradicting it directly, as when an answer sent users to the "Plans and Billing section" to view rate limits and the reference named the "Rate Limits tab".

The Python call that starts this test for the basic pipeline is:

```python
e2e_accuracy, e2e_results = evaluate_end_to_end(answer_query_base, db, eval_data)
```

It worked through 100 questions at roughly 5 to 6 seconds each, and the progress log reported a running accuracy of 0.70 once the first 10 were graded. Absolute values will differ when the notebook is re-run on current models.